Claude for small business can usually build a connection to a system it doesn't connect to yet, a capability Anthropic calls "Build what we didn't ship." The owner tells Claude what the system is and what they need. Claude then builds the connection so that the owner's other workflows can use that data. The new connection is read-only to start, and any changes wait for the owner's approval.